**Caching, counting or batching Claude requests that need sourced answers**

An application on the Claude API may cache long documents, count tokens, or process requests in batches, and still need answers that point to their supporting passages. These needs can be met together, because prompt caching, token counting and batch processing are all compatible with the citations feature. The developer turns the feature on by setting `citations.enabled=true` on each document in the request and can keep using those three features alongside it.